**Sandbox credential-masking fields in `Settings`**

`decode`, `maskClaims`, `extract`, `onExtractNoMatch`, `awsPairs` and `sigv4` are sandbox credential-masking fields that version 0.3.224 of the Claude Agent SDK for TypeScript added to `Settings`. They come in three groups:

- `decode: 'jwt'`, used with `maskClaims`
- `extract` and `onExtractNoMatch`, which sit on `envVars`
- `awsPairs` and `sigv4`, which serve AWS SigV4 re-signing